A user's Titan password is never passed to Claude when Claude is connected to that user's Titan business email account, according to the plugin's listing in the Claude marketplace. The same listing identifies OAuth 2.0 as the standard that the connection uses. Both statements describe Titan MCP, the integration that the Titan Email plugin provides for reaching mail, calendar, tasks and contacts.